After four months running a Model Context Protocol (MCP) Working Group, Dele notices that nobody outside the group knows what it is doing. One design decision has been stuck for weeks, and the plan for upcoming work exists only in his head.

SEP-2149, the Final process proposal MCP Group Governance and Charter Template created 2025-01-15, gives Working Group Leads four duties that cover this. They maintain the group's roadmap. They escalate blocked decisions to Core Maintainers, an org-wide role on MCP's Contributor Ladder, with clear context. They continuously seek feedback from one or more Core Maintainers on the group's general direction. They provide quarterly status updates to the Community and Core Maintainer Group.

Dele writes the roadmap down, sends the stuck decision up with its background, begins checking direction with a Core Maintainer, and prepares his quarterly update. These duties apply to Working Group Leads rather than Interest Group Facilitators.